**What a `PreToolUse` hook receives in the TypeScript Agent SDK**

When a hook input's `hook_event_name` is `"PreToolUse"`, the callback can read the tool's name in `tool_name`, its input in `tool_input` and the ID string in `tool_use_id`, along with all `BaseHookInput` fields. The input is typed `unknown`. Tools from an MCP server also bring `mcp_server` on Agent SDK v0.3.274 or later. The TypeScript Agent SDK names this shape `PreToolUseHookInput`.

```typescript
function inspect(input: HookInput) {
  if (input.hook_event_name === "PreToolUse") {
    console.log(input.tool_name, input.tool_use_id, input.tool_input);
  }
}
```